**Q: No earnings call data for my prospect. What does the S&P Global Sales/BD tear sheet do then?**

It swaps in a different section. Normally the Sales / Business Development tear sheet in the S&P Global plugin includes Strategic Priorities & Management Commentary, which draws strategic themes from the company's most recent earnings call. When earnings call data isn't available, which is common for private companies, the skill's reference has Claude replace it with "Recent Developments". That replacement pulls from whatever news or announcements the tools return.